"Saying it well" is the closing part of `absent-is-not-zero.md`, a guidance file shared across Anthropic's Claude for Manufacturing plugin. It deals with how a data problem is communicated to the people who work in a plant. Its position is that the plant person does not need the mechanism behind the problem. In the file's words, "They need to know which numbers to trust and what to go fix."